**When to classify an offering again**

The promptable or non-promptable classification on Claude Platform records whether an offering's instructions to Claude and output from Claude are open-ended or reliably limited. Classify the offering again before you make any of these changes:

* Add a chat box, a custom instructions field, or an API
* Show Claude's output where you used to show only your own data
* Let people edit or extend a result by prompting
* Accept a new kind of content, such as links or file uploads